**Briefing in Cowork is slower than usual today. Any way to tell what's holding it up?**

Look at the progress panel. Cowork, Claude's workspace for working across your tools, uses it to show in real time which connectors are being queried. Connectors are the links to services such as Slack and Notion, or to Claude in Chrome for a dashboard. When a briefing is taking longer than you expected, the panel lets you see which platform is the bottleneck, so you don't have to guess where the delay is coming from.